Adaptive thinking, Claude's per-request control of its own reasoning, should stay at its default until your tests say otherwise. By default Claude thinks as much as the request and the model's default effort call for. Change it on Claude Platform when testing shows too much or too little thinking, or more specifically when:

* Requests that need little reasoning get long reasoning.
* A request that needed care gets a fast, shallow answer.
* Just some turns of a conversation are hard.
* The model you call answers without thinking unless asked.